**Q: How is the agent for each document actually constructed in the Claude Cookbook's LlamaIndex example, and where do all those agents get kept?**

The "Multi-document agents" recipe (published March 2, 2024) calls `ReActAgent.from_tools`, with `ReActAgent` imported from `llama_index.core.agent`, once per document. It stores the results in a Python dictionary keyed by document title:

```python
from llama_index.core.agent import ReActAgent

agents = {}

# inside the loop over document titles
agent = ReActAgent.from_tools(
    query_engine_tools,
    llm=llm,
    verbose=True,
)
agents[wiki_title] = agent
```

Here `query_engine_tools` is the list of that document's two tools, `vector_tool` and `summary_tool`. The `llm` variable is Claude Opus 5.5, created with `Anthropic(model="claude-opus-5-5")`, and `wiki_title` is the title, so `agents["Toronto"]` is the agent for the Toronto page.